Having heard that enums behave differently in the new SDK, a contractor maintaining a PHP fantasy-football stats site prepares to rewrite every place that builds a Claude request or reads a reply. Most of that work can be skipped.

In v1 of the Claude API PHP SDK (API version `2026-10-21`), an enum case that you pass in is stored as its value instead of as the case. The rest stays put:

- `with()` and setters such as `withAllowedCallers()` still accept either a case or its value.
- The JSON sent to the API is the same.
- Objects that the SDK builds from a response don't change.

The stored value is also what the property types already declared. This line therefore needs no edit:

```php
$tool = CodeExecutionTool20250825::with(allowedCallers: [AllowedCaller::DIRECT]);
```

Only code that reads such a property back and compares it with a case needs attention. That comparison is now silently false, so compare with `AllowedCaller::DIRECT->value`.